**The lifecycle of a Message Batch**

The Message Batches API separates submitting work from collecting it. A client sends a set of Messages API requests, Claude processes them asynchronously, and the client reads the results afterward. Between those points the client learns about progress by polling, which means fetching the batch repeatedly until its status shows that processing is over.

In the Python SDK, `client.messages.batches.retrieve` fetches the current state of a batch by ID. The value to watch for is a `processing_status` of `"ended"`. In the loop below, `client` is an `anthropic.Anthropic()` instance and `message_batch` is the object returned when the batch was created.

```python
import time

while True:
    batch = client.messages.batches.retrieve(message_batch.id)
    if batch.processing_status == "ended":
        break
    print(f"Status: {batch.processing_status}, processing: {batch.request_counts.processing}")
    time.sleep(60)

print(f"Succeeded: {batch.request_counts.succeeded}")
print(f"Errored: {batch.request_counts.errored}")
```

The `request_counts` object serves two purposes. While the loop runs, `processing` gives the number of requests still in progress. After the batch ends, `succeeded` and `errored` summarize how the requests turned out. A status of `"ended"` therefore does not mean that every request worked, and the counts are the quick way to see whether some failed.

Two clocks govern this lifecycle. The processing clock is short: most batches finish within 1 hour, and none runs longer than 24 hours. A 60-second pause between checks is small against those durations. The retention clock is longer: results are available for 29 days after creation. That period is counted from the moment the batch was created, so time spent processing is part of the 29 days. An application that wants the output for longer should copy it into its own storage inside that window.